For the Zoom Video SDK on Android, Zoom's docs are at https://developers.zoom.us/docs/video-sdk/android/, and the API reference is at https://marketplacefront.zoom.us/sdk/custom/android/index.html. A broader guide is also named, the parent file `../SKILL.md`, located one folder up from the Android skill. These three pointers make up the "Key Sources" list of `zoom-video-sdk-android`, a skill for native Android video apps in the partner-built Zoom plugin, which is kept in Anthropic's `knowledge-work-plugins` GitHub repository.